**Which Contentful MCP tools deal with entries and assets? I'm planning a content cleanup and want the exact names.**

The Contentful MCP plugin page in the Claude marketplace lists tools for both. For entries, they include `create_entry`, `append_entry_field`, `archive_entry` and `delete_entry`. On the asset side, the listed tools include `archive_asset`, `delete_asset` and `create_upload_session`. Archiving and deleting appear as separate tools for entries and for assets alike. Whether an AI client can use any one of them depends on the space's configuration, since the Contentful Remote MCP App lets admins toggle individual tools on or off.